**`omitClaudeMd` in Claude Code**

`omitClaudeMd` is an option for subagents that arrived in Claude Code 2.1.271. It can appear in agent frontmatter or in `--agents` JSON. With it, custom subagents and plugin subagents can run without the user, project and local CLAUDE.md files. The option has a limit: managed policy files are not left out and still load.